Anyone who wants to see what the Claude Code Migration Kit left behind the first time it was dogfooded, meaning used on an actual migration, can look at the artifacts saved from that run. These files are a preserved record and should not be treated as runnable demos. Anthropic keeps them in the GitHub repository anthropics/code-migration-kit-with-claude-code, under the folder named `examples/run1-toml`.